Reading through a migration run, a platform engineer discovers that some subagents ran on whatever model was the default, though nobody had chosen it. He asks whether that matters. Under Anthropic's Claude Code Migration Kit it does: the kit's `CLAUDE.md` calls running subagents on an untriggered default a process violation, to be logged in the Deviation log section of `RULEBOOK.md`.

The reason is that the model plan, which assigns model tiers to the migration's roles, is the human's decision. It is made at the feasibility gate, in prompt 00's Model plan section, and it binds every prompt after feasibility. Prompts 01 through 06 take the chosen tiers as explicit `[model]` placeholders. The default-model run therefore goes in the deviation log, and the `[model]` placeholders in those prompts should carry the tiers that were chosen at the gate.